**Q: I run paid campaigns for a living, so I'm wondering: what jobs does Claude's reasoning actually handle inside Advolve's platform?**

Anthropic's case study on Advolve names five areas where Claude's reasoning capabilities help the company. The first is end-to-end workflow automation across advertising platforms. The second is real-time data validation together with process integrity checks. Claude's reasoning also supports dynamic budget allocation and optimization, as well as multi-platform content generation and deployment. The fifth area is complex decision-making for campaign management. Advolve, a B2B company that automates digital customer acquisition, uses Claude as the central orchestrator of the AI platform where this work happens.